# Setting a temporary organization-wide value on a plugin, then undoing it

Suppose an organization-owned plugin should hold the organization-wide installation setting `not_available` for a week while it is reworked. The Plugins API, available to Claude Enterprise organizations only, does this with an Enterprise Admin API key: `read:plugins` to look, `write:plugins` to change. The examples use the Python SDK.

**1. Note the starting state.** The listing is ordered by `created_at` descending and includes every group's setting. The organization-wide setting appears only if the plugin has one of its own; no such entry means that the plugin inherits its marketplace's default. The `target_type` filter (`organization` or `rbac_group`) narrows the list.

```python
import anthropic

client = anthropic.Anthropic()
settings = client.organization.plugins.installation_settings
plugin_id = "plugin_01Hq3vX8kZcN2mB7pR4tY9wL"

for setting in settings.list(plugin_id):
    print(setting.installation_preference)
```

**2. Write the value.** The first argument is the target: `"organization"` here, or an ID such as `"rbac_group_01F3xQqQzXyWvUtSrQpOnMlK"` for one group.

```python
settings.update(
    "organization",
    plugin_id=plugin_id,
    installation_preference="not_available",
)
```

`installation_preference` is the only body field of `POST /v1/organizations/plugins/{plugin_id}/installation_settings/{target}`, and it is required. Its other values are `required`, `auto_install` and `available`. Java and PHP spell the field `installationPreference`; C# and Go spell it `InstallationPreference`.

**3. Undo it according to the starting state.** If the plugin had its own value, write that value back. If it was inheriting, remove the setting:

```python
settings.remove("organization", plugin_id=plugin_id)
```

Writing the default's value by hand is not equivalent. Any value set on the `organization` target keeps `organization_installation_preference_inherited` at `false`, and the plugin does not follow later changes to the marketplace default. Removal restores inheritance and leaves group settings as they were.